**We keep a drawer of real phones and tablets for QA. I suspect even that can't catch every layout bug. True?**

That matches what Anthropic says in its article "Build responsive web layouts". Device testing catches many real-world rendering issues, and many teams keep actual phones and tablets to check layouts on iOS Safari, Android Chrome and various screen densities. The article names two limits. The process is time-consuming: testing every layout change across six or eight devices adds friction to the development cycle. Coverage is also incomplete, since such a set still can't catch every edge case across the hundreds of device and browser combinations that users actually have.